An operations analyst suspects that sign-in failures rose overnight. She knows what she wants to see but not the query language of the log store, so she normally waits for an engineer to be free.

Claude Code can query logs from a plain English request: it writes the query, runs it, and reports what stands out. This needs the data warehouse or log store added as a claude.ai connector or MCP server, so that connection has to exist first. Then she asks:

```text
show me all failed logins for the auth service over the past 24 hours. write the query, run it, and tell me what stands out
```

Her prompt names the event (failed logins), the service (auth) and the window (the past 24 hours). For a different question she replaces those details and keeps the final sentence.